**We revoked Mail.Send for Claude's Microsoft 365 connector a while ago. A colleague re-ran admin consent, and now the permission is back. Bug?**

That's expected behavior. Running Microsoft Entra admin consent again adds back every permission Claude's Microsoft 365 connector requests, including ones you revoked earlier. After any repeat consent, revoke again the permissions you still want removed.

While you're there, inspect the grant itself. Some Microsoft Graph permissions overlap, and your tenant's grant may include permissions beyond those the connector now requests. To block sending and organizing email, for instance, the set to revoke is `Mail.Send`, `Mail.ReadWrite` and `MailboxSettings.ReadWrite`.